# Federation Rules in the Claude API

The Claude API has a beta group of organization endpoints for federation rules, which belong to workload identity federation (WIF). They all share one base path, `/v1/organizations/federation_rules`. Five operations act on rules themselves: create, list, get, update and archive. Three more act on the workspaces attached to a rule: add, list and remove.

## The credential

All eight endpoints ask for the same credential, an OAuth access token that carries the `org:admin` scope. An Admin API key does not work on any of them, whether the call reads a rule or changes one.

## Two objects used with rules

The `BetaFederationRuleMatch` object answers the question "Does the incoming JWT qualify?" A JWT is a JSON Web Token. The object is evaluated by looking only at the fields that have been filled in. Each populated field has to pass for the token to qualify, and a field that was omitted is skipped. A match with two populated fields therefore sets two tests, and a token that passes only one of them does not qualify.

The `BetaServiceAccountTarget` object has a different job. It binds to one fixed service account, which it identifies by ID.

The two objects can be told apart by what they refer to. `BetaFederationRuleMatch` concerns the incoming token and whether it qualifies for the rule, while `BetaServiceAccountTarget` concerns the service account that is bound.